While preparing a Claude connector for her firm's project-tracking tool, Oksana finds that the company's authorization server gives applications no way to sign themselves up as clients. Its metadata has no `registration_endpoint`.

That means the server doesn't support Dynamic Client Registration (DCR), the mechanism through which Claude registers itself as an OAuth client. Oksana has three ways forward:

* Add a `registration_endpoint`, so that DCR works.
* Support a Client ID Metadata Document (CIMD) instead. Claude normally selects CIMD only when the metadata advertises both `"client_id_metadata_document_supported": true` and `"none"` in `token_endpoint_auth_methods_supported`.
* Switch to `oauth_anthropic_creds`, where she creates a client and enters its ID and secret in the developer portal. This is possible only if the listing doesn't use a URL pattern, the option where each customer enters their own URL.

Her remote MCP server has one URL for everyone, so all three remain open.